**Q: Exact commands, please: first step on a fresh Docker Compose host joining an existing Claude Enterprise MCP tunnel.**

Create the deployment directory, its `.env` file and the `data` directory. Take the tunnel ID, tunnel domain and both image digests from the first host's `.env` file, where the first host is the one you set up first.

```bash
mkdir -p mcp-tunnel/config && cd mcp-tunnel
cat > .env <<'EOF'
TUNNEL_ID=tnl_01...
TUNNEL_DOMAIN=abc123.tunnel.anthropic.com
PROXY_IMAGE=us-docker.pkg.dev/anthropic-public-registry/images/tunnel-gateway@<gateway-digest>
TUNNEL_CLIENT_IMAGE=us-docker.pkg.dev/anthropic-public-registry/images/tunnel-client@<client-digest>
EOF
sudo install -d -m 0700 -o 65532 -g 65532 data
```

The last line creates `data` with mode `0700`, owned by user and group `65532`. If this machine already runs a tunnel stack from a directory named `mcp-tunnel`, choose another install name, since reusing it replaces that stack's containers and can overwrite its files.